**Choosing which plugins may push channel messages**

Claude Code starts from a default list of plugins that are permitted to push channel messages. An organization that wants different plugins on it supplies a list of its own, which takes the place of the default. This requires `channelsEnabled: true`. The replacement list is delivered through managed settings under the key `allowedChannelPlugins`.